An assistant corporate secretary sees that an annual report is due soon and asks whether Claude can submit it to the state and fetch proof of the company's standing at the same time.

With the entity-compliance skill in the corporate-legal plugin of Anthropic's claude-for-legal repository, the answer to both is no. The skill does not file anything. Its output is a tracker and a to-do list, and the filing itself is done by the attorney, outside counsel or the registered agent.

It also does not pull good standing certificates. The tracker records when certificates were last confirmed, and obtaining them is manual or done through the registered agent. Her route is to have one of those people make the filing and get the certificate. Afterward, `/corporate-legal:entity-compliance --update` lets the attorney tell Claude what was filed so the tracker reflects it.